A startup's sprint-planning bot creates its session without complaint, then can't touch any Linear issues. The developer had treated a successful create call as proof that the stored login was good.

With Claude Managed Agents, that inference doesn't hold. An agent declares MCP (Model Context Protocol) servers, and a vault, Anthropic's credential store, supplies their credentials through `vault_ids` at session creation:

```json
{
  "agent": "agent_abc123",
  "environment_id": "env_abc123",
  "vault_ids": ["vlt_abc123"]
}
```

If a credential in that vault is invalid for a declared MCP server, the session is still created successfully. The problem surfaces as a `session.error` event that describes the MCP auth failure. The bot should therefore watch the session's events for `session.error` to detect a bad Linear credential, since error handling around the create request won't catch it.